Medium confidence is the middle level in the Brand Voice plugin's methodology for scoring generated brand guidelines. It means a section is reasonable but could benefit from more data or team confirmation. At least 2 of these criteria must hold: 1-2 corroborating sources, guidance inferred from patterns rather than explicit instruction, minor inconsistencies resolved via recency or authority, content that is actionable though some interpretation was required, and possibly one unresolved conflict. An example is social media tone inferred from email templates and one Slack thread when no official social media guidelines exist. Brand Voice is Tribe AI's plugin for Claude Cowork.